**Q: I assumed `read_only` on a Managed Agents memory store was just a hint in the prompt. Can the agent ignore it and write anyway?**

It can't. The `access` field on a `memory_store` session resource in Claude Managed Agents is enforced at the filesystem level, so a store mounted as `read_only` rejects writes. The other value, `read_write`, is the default you get when you omit `access`. Writes to a `read_write` mount produce memory versions, which are immutable records of each change, attributed to the session that made them. Memory stores are in beta. On self-hosted sandboxes the directory is a local copy that your worker syncs rather than a live mount, and on Amazon Bedrock the agent uses service-run memory tools instead of a mounted directory.